`TranscriptionAudioDelegate` is the C++ class that processes meeting audio in Step 5 of the Linux transcription bot guide, part of the Zoom plugin (`partner-built/zoom-plugin` in the GitHub repository anthropics/knowledge-work-plugins). It inherits from `IZoomSDKAudioRawDataDelegate`, a Zoom Meeting SDK interface for receiving raw audio. The class holds an `AssemblyAIClient` member named `transcription_client`. The constructor opens that client's connection and the destructor closes it.

```cpp
class TranscriptionAudioDelegate : public IZoomSDKAudioRawDataDelegate {
private:
    AssemblyAIClient transcription_client;
public:
    TranscriptionAudioDelegate() {
        transcription_client.connect();
    }
    ~TranscriptionAudioDelegate() {
        transcription_client.disconnect();
    }
};
```